While tidying his project's `.claude/settings.json`, Dario spots an empty list in the entry for the team's release check and wonders whether it is leftover clutter he can delete:

```json
{ "type": "command",
  "command": "${CLAUDE_PROJECT_DIR}/.claude/hooks/release-gate.sh",
  "args": [] }
```

The entry is a Claude Code command hook. A hook is a script that runs before Claude acts and can allow, ask, or block the action, and `command` names the script to run. The empty list is there on purpose: `"args": []` makes Claude Code run the script directly instead of through a shell. Dario should leave the line in place to keep that behavior. The script itself, saved as `.claude/hooks/release-gate.sh`, has to be made executable with `chmod +x`.